A veterinary clinic wants an assistant that checks open appointment slots and looks up vaccine schedules through two Python functions. The developer asks whether to write the back-and-forth with Claude by hand or let the SDK manage it.

For an agent with custom tools on the Claude Messages API, the default is the SDK's tool runner, a beta helper that calls the API, executes the requested functions and returns their results until Claude stops calling tools. Four needs point to a manual agentic loop instead, meaning a loop the developer writes:

- human-in-the-loop approval
- custom logging
- conditional execution
- async tools, where a slow call is answered right away with `status: "running"`

The clinic's two lookups are quick and involve none of these, so the tool runner is the right start. If staff later have to approve each booking, the manual loop becomes the recommended design.